# The life of a Claude Tag Slack channel record

This timeline follows one channel as the `anthropic_beta_claude_tag_slack_channels` data source of the Anthropic Terraform provider reports it, tracking three read-only attributes: `id`, `created_at` and `updated_at`.

**Before setup.** A query that names the channel through `slack_channel_id` (Slack's identifier for it) returns nothing, because the channel is not set up.

**Setup.** The channel has an `id` beginning with `slch_`. Its `created_at` holds the time it was set up, whichever route was used.

**While the channel is not configured.** This is the one exception to a stable identifier: such a channel can get a new `id`.

**A setting changes.** `updated_at`, the time Claude Tag's record of the channel last changed, moves forward, as it does on every change to a setting. `created_at` stays put, since it does not change for as long as `id` does not.

**Something unseen changes.** `updated_at` can also move when the change concerns something that no response holds. A later timestamp is therefore a prompt to read the channel again. It is not evidence that a setting is different.

**A Bundle is attached or detached.** That action does not by itself move `updated_at`.

**Removal and a second setup.** The channel now has a new `id`, and the old one keeps returning 404. To find the new identifier, look the channel up by its Slack identifiers:

```hcl
data "anthropic_beta_claude_tag_slack_channels" "lookup" {
  slack_workspace_id = "T0123ABCD"
  slack_channel_id   = "C0456EFGH"
}
```